**Finishing the two tunnel config files**

The last command when you write configs for a Claude Enterprise MCP tunnel on Docker Compose sets their mode:

```bash
chmod 644 config/*.yaml
```

Before running it, confirm the tunnel client's reference values. The client reaches the proxy at `http://mcp-proxy:8080` (`proxy.url`, with `allow_non_loopback: true`), finds its connect token at `/etc/tunnel-client/connect-token` (`relay.token_file`), and has `drain_timeout: 60s`. Check as well that nobody replaced `${TUNNEL_ID}` in `relay.tunnel_id` with a literal ID. The file that holds these values is `config/tunnel-client.yaml`.